Tomás owns a bakery with nine employees. Two good bakers left this year, and he has no personnel department to run engagement surveys or tell him why people are unhappy.

His position matches that of most owners served by Pacific Community Ventures (PCV), a mission-driven community lender. Anthropic's case study describes them as mostly small businesses without the HR teams that larger companies rely on to hear their people. PCV fills that gap with worker surveys. Workers answer open-ended questions by voice through AIKKA, PCV's smartphone survey tool, and Claude tags the transcripts for sentiment, emotion and theme. PCV then removes names from the responses and packages them into feedback loops around retention and satisfaction that owners can act on. The surveys run within PCV's national Good Jobs Community of Practice program among small business owners and their workers.